# Incident Procedure for Specialized Access in Anthropic's Cyber Verification Program

Anthropic's Cyber Verification Program (CVP) sets security requirements for each access level that a customer holds. They apply to the customer's Approved Users and to its Granted Workspaces. At the Specialized Access level, a Granted Workspace is limited to 25 Approved Users who personally perform or directly supervise the work for which the grant was approved, and the customer may ask for more seats in writing.

One Specialized Access requirement is the Incident Procedure. The customer must maintain a documented procedure for suspected compromise or misuse of the grant. The trigger is suspicion, so the procedure applies before a compromise is confirmed, and it addresses misuse as well as compromise.

The procedure must cover three subjects:

1. Credential revocation
2. Seat suspension
3. Notifying Anthropic

Two other rules put time limits on these subjects. The Specialized Access Revocation requirement says that the customer must be able to revoke any compromised credential or identity within 24 hours. The Incident Reporting requirement, which holds at all access levels, says that suspected breaches or misuse involving the grant must be reported to Anthropic within 72 hours, or within 24 hours for a security incident.

## Government entities

A government entity has another way to meet the Incident Procedure requirement. A FISMA Authority to Operate with an annual independent Inspector General assessment against NIST SP 800-53, or an equivalent national scheme, satisfies it. The same authorization also satisfies two more Specialized Access requirements: Managed Devices and Malware Protection, and Background Checks. All other requirements continue to apply to that entity.